**Which research and discovery services can the litigation-legal plugin pull from?**

Four legal research connectors are named for the Litigation Counsel Plugin in Anthropic's claude-for-legal repository:

- **CourtListener** covers U.S. court opinions, PACER dockets and citation verification.
- **Trellis** is a state trial court dataset with dockets, rulings, verdicts, and analytics on judges and opposing counsel.
- **Everlaw** connects to your own eDiscovery projects.
- **Aurora** provides read-only Consilio ediscovery, with every record cited to source.

A citation retrieved through any of the four carries a tag naming its source, so it can be traced back.